Self video, the local user's own video, is handled separately from remote video in the Zoom plugin's Windows example for the Zoom Video SDK Canvas API (`anthropics/knowledge-work-plugins`). Code that reacts to video status changes therefore leaves the local user out. It identifies that user and compares each list entry against it:

```cpp
IZoomVideoSDKUser* myself = g_sdk->getSessionInfo()->getMyself();
// inside the loop
if (user == myself) continue;
```

The entries come from an `IVideoSDKVector<IZoomVideoSDKUser*>`, whose size is given by `GetCount()` and whose items are fetched with `GetItem(i)`. The callback holding this loop is `onUserVideoStatusChanged`.